A client that stores Claude's replies and tool results in its own format and reconstructs them for the next Claude API call may resend them with a different serialization. Cutting or editing past turns also changes the prefix that prompt caching depends on. The safe habit is to add new entries only at the end and to return assistant `content` and `tool_result` blocks unmodified. These history-handling mistakes are the typical reasons cache diagnostics reports `messages_changed` for a request.